# Troubleshooting: a member can't use your organization's extension in Claude Desktop

This entry is for Team and Enterprise organizations that upload their own desktop extension, a local MCP server packaged as an `.mcpb` file.

**The extension shows Disabled and "Not allowed in your current organization."**
Your allowlist of permitted extensions is on, and Claude Desktop turned the extension off, which also produces an **Extensions Disabled** dialog. This happens to directory installs that aren't on the list and to every extension installed from an `.mcpb` file. Add the extension to the list. If the member got it from the directory, it turns on again when Claude Desktop next checks the allowlist, with no reinstall. If it came from an `.mcpb` file, the member must install it again, this time from the directory.

**The member can't install anything from the directory.**
Look at the device keys, the settings that your device management tool installs on the computer. When `isDesktopExtensionDirectoryEnabled` is `false`, directory installs are blocked, your uploads included, and extensions installed from the directory stop updating. Installing an `.mcpb` file the member has remains possible while the allowlist is off.

**The member sees "This extension isn't signed. Ask your administrator to allow it or install a signed version."**
The key `isDesktopExtensionSignatureRequired` is `true`, which prevents installing unsigned extensions. Unsigned extensions the member already has keep working, so an older unsigned extension may run on the same computer.

**Device key checklist for uploaded extensions**
- `isDesktopExtensionEnabled` is not `false`.
- `isDesktopExtensionDirectoryEnabled` is not `false`.
- The extension is signed if `isDesktopExtensionSignatureRequired` is `true`.